`defaultTest` is the part of `promptfooconfig.yaml` where the classification evaluation in Anthropic's claude-cookbooks repository defines its transform function. The transform is written in Python. Its role is to extract from the LLM response the specific output that the evaluation is meant to test. The `promptfooconfig.yaml` file also defines the prompts, providers, tests and output path for the Promptfoo run.